List Plugin Shares, an endpoint of the Claude API's Plugins API for Claude Enterprise organizations, can be called with curl as shown here. `$PLUGIN_ID` holds the ID of a member-owned Plugin, and `$ANTHROPIC_API_KEY` holds an accepted key, sent as a bearer token in the `Authorization` header. The `anthropic-version` header is present because the request sends no `anthropic-beta: ce-plugins-2026-09-01` header.

```bash
curl https://api.anthropic.com/v1/organizations/plugins/$PLUGIN_ID/shares \
    -H 'anthropic-version: 2026-10-21' \
    -H "Authorization: Bearer $ANTHROPIC_API_KEY"
```